**Raising `ToolError` from a Python URL policy**

`ToolError` signals refusal inside a URL policy, the function that vets `navigate` URLs for Claude's browser toolset (beta, Python and TypeScript SDKs). Once it is raised, the driver's `navigate` is skipped and Claude reads the error's message. If the function finishes without returning anything, the URL is allowed. Below, `is_allowed` stands for your own boolean URL test.

```python
from anthropic.tools import ToolError
from anthropic.tools.browser import BetaURLContext


def url_policy(context: BetaURLContext, url: str) -> None:
    if not is_allowed(url):
        raise ToolError(f"blocked: {url} is not on an allowed host")
```

TypeScript policies throw the same-named error.